**Enterprise Admin API keys belong to the organization**

The owner of an Enterprise Admin API key is the organization, not the individual who created it. For that reason the key goes on working after its creator has left. This is the key type used with the Claude Tag API, the Claude Enterprise beta for managing Claude in Slack. The organization's primary owner creates it with the `read:claude_tag` scope, adding `write:claude_tag` when the key must make changes. It shouldn't be shared or checked into source control.